**I run a small agency and want a separate support bot for each client. I'm assuming Claude can set those up in Chatbase for me rather than me building each by hand?**

That assumption holds. The Chatbase MCP server, Chatbase's official Claude connector, lets Claude create, clone and update support agents in your Chatbase workspace. The marketplace listing gives your case as an example: one agent per store, brand or agency client. Claude can also configure each agent's actions and widgets. Cloning lets you start a new client's agent from an existing one, and the relevant tools include `chatbase_create_agent`, `chatbase_clone_agent` and `chatbase_update_agent`.